**Q: How much autonomy should an AI agent get on day one?**

As much as its demonstrated reliability supports. Claude Academy's course "Building Effective Human-Agent Teams" says that trust on a human-agent team is built over time. Its guidance has two parts: grant autonomy in proportion to the reliability the agent has shown, then expand that autonomy deliberately.

So a team doesn't hand an agent everything at the start, and it doesn't let the agent's scope grow by accident either. Each expansion is a choice the team makes. The course lists gradual release among its four principles of healthy human-agent teams, next to clear roles, a written north star (the team's goal), and the right information access.